A crossword publisher's developer is sketching a small Ruby wrapper around Claude's bulk clue-writing jobs. Her outline has five verbs: start, check, fetch, stop and browse. For "fetch" she has pencilled in `results`.

Message Batches in the Claude Ruby SDK covers all five, each called on `client.messages.batches`. The pencilled name is the one to fix: Ruby has no `batches.results`, and output is read through `results_streaming`.

```ruby
batch = client.messages.batches.create(requests: requests)  # start
client.messages.batches.retrieve(batch.id)                  # check
client.messages.batches.results_streaming(batch.id)         # fetch
client.messages.batches.cancel(batch.id)                    # stop
client.messages.batches.list.auto_paging_each { |b| puts b.id } # browse
```

Here `requests` is an array of hashes with `custom_id` and `params`. Three of the calls take the batch's `id`, so the wrapper should save it right after `create`; a batch can run for up to 24 hours.